**What do I lose by dropping `eager_input_streaming`?**

*Cleaning up a TypeScript agent I inherited. One tool definition has `eager_input_streaming: true`. The request already streams, so this looks redundant. Safe to delete?*

It isn't redundant. Streaming the request and streaming a tool's input are controlled separately on the Claude API. When a tool lacks `eager_input_streaming: true`, the API buffers each of that tool's input parameters. The `input_json_delta` events, which carry pieces of the tool input's JSON, then arrive together in one burst at the end instead of flowing while the input is generated. Anything in your agent that displays or tracks the arguments as they form would sit idle and then receive everything at once. The setting lives on the tool, so keep it there and add it to any other tool whose input should stream.